A new reusable form definition in BigID, called a PIA custom template, can be produced through Claude in two ways. The first starts from a document the user uploads in Word, Excel or PDF format. The second applies when no document is supplied, and gathers the material through an interview with the user. Both routes belong to the BigID plugin's `bigid-create-assessment-template` skill.